**Pre-launch checklist for a Claude service that sets `inference_geo`**

The `inference_geo` parameter tells Claude Platform where to run model inference, either `"us"` or `"global"`. Work through these checks before the first production request.

- [ ] **Every model that receives the parameter is Claude 4.6 or later.** Earlier models don't support `inference_geo` and answer with a 400 error when a request contains it. Strip the field from those calls. Such models bill at standard pricing, and the migration from the legacy global routing opt-out left that pricing as it was.

- [ ] **The cost estimate matches the platform.** Anthropic's rule of 1.1x for `"us"` and standard rates for `"global"` holds on the first-party Claude API, on Claude Platform on AWS, and on Claude Models on Google Cloud (Anthropic managed). Amazon Bedrock and Claude Models on Google Cloud (Google managed) are partner-operated and set their own regional pricing, so the rule doesn't describe them.

- [ ] **Batch jobs set the geo on individual requests.** The Batch API accepts `inference_geo`, and each request inside a batch may carry a value of its own.

- [ ] **The workspace geo was confirmed at creation.** Workspace geo covers data at rest and endpoint processing such as code execution, and it can't be edited later. To set it in the Claude Console, start at `platform.claude.com/settings/workspaces` and choose **Create workspace**, which opens `platform.claude.com/settings/workspaces/new`. Supply a name, check the **Workspace geo** value (only `"us"` is currently offered), and finish with **Create workspace**.

- [ ] **The workspace allows the geos that the code requests.** A value absent from `allowed_inference_geos` produces a 400 error.